**Q: Anthropic Python SDK 1.14.0: anything in it besides the OpenTelemetry client tracing?**

Yes, that release of 2026-10-14 made four API additions. The Admin API gained telemetry destinations, and a test endpoint for telemetry destinations shipped in the same version. Agents in Managed Agents received an `execution_identity` field. Spend limit lists gained a new error, `organization_type_not_supported`.

If your Python code manages telemetry destinations through the Admin API, works with `execution_identity` on a Managed Agents agent, or handles `organization_type_not_supported` when listing spend limits, 1.14.0 is the version where those items arrived in the SDK.